When someone wants a finished document, spreadsheet or slide deck instead of a bare answer, Anthropic's product overview page offers Claude for the job. The person decides which files and tools are open to it and describes the outcome in everyday words. The files that come back stay under human control, since the person reviews them, makes edits and gives the final sign-off. This handing over of real tasks is why Anthropic presents Claude as a collaborator and says it is more than an AI assistant.